Two AWS accounts, one command, two outcomes: at a museum audio-guide company, the application succeeds in the first account and fails with `ResourceNotFoundException` in the second. The developer starts hunting for a typo.

The command requests access to zero data retention (ZDR) for end customers on Amazon Bedrock. It is run once for each account, with AWS CLI 2.42.0 or later, after outbound identity federation is on:

```bash
aws bedrock start-trusted-access-program-account-application \
  --program-identifier anthropic-zdr-platform \
  --region us-east-1
```

A successful response includes an `applicationToken`, which goes into the Verification Portal link that the admin uses to link the account. A `ResourceNotFoundException` from this command means that AWS doesn't offer the program to that account. For the second account, the next move is to send the AWS account ID to the Anthropic account team.